**Terse one: Compliance API Security posture check, row 10 placeholder resolved. Notify a human or close silently?**

Notify by default. A row 10 placeholder represents an attestation that the response showed without a matching stored activity, and it resolves once two runs in a row don't show that attestation. Flag the resolution for review unless one of these holds:

1. A newer stored activity for the control explains it.
2. An unresolved row 10 mismatch for the same control explains it.
3. Both of the runs show `descriptive`.

The third exception needs both runs. If only one of them shows `descriptive` and neither of the first two exceptions applies, send it for review.